**I'm fairly new to this and about to move our app to a newer Zoom Meeting SDK React Native wrapper. Apart from Zoom's own options, is there anything about our framework setup I ought to look at again?**

Two things, according to the version drift guidance in the Zoom plugin, a partner-built Claude plugin in Anthropic's knowledge-work-plugins repository. The first is the React Native framework compatibility window, meaning the range of React Native versions that the wrapper works with. The second is the Expo support status. The guidance says to reconfirm both, because the wrapper and the native SDKs evolve, so an answer found for an earlier version needs checking again.